**A full sync that includes MCP tunnel setup**

On Argo CD, setup for a Claude Enterprise MCP tunnel runs again through a full sync, started after one value has been switched off. Leave the `mcp-tunnel` Secret alone while doing so. If an earlier sync failed, follow "An Argo CD sync fails at setup" to start the new one. Installs that bring their own certificate authority (CA) restore the value to `true` afterward. On research preview tunnels, release 3.0.0 or newer is required. The value to set to `false` beforehand is `setup.skip`.